**Kinds of entry in an agent's `tools` array on Amazon Bedrock**

The `tools` array of a Claude Managed Agents agent on Amazon Bedrock (beta, set with `POST /anthropic/v1/agents`) accepts four kinds of entry:

- The built-in agent toolset enables or disables groups of built-in tools.
- An MCP toolset configures tools from an MCP server that is defined in `mcp_servers`.
- A custom tool is one that the API client runs rather than the agent.
- The memory toolset lets the agent read and write the memory stores attached to its session.